An engineering lead asks which of three agent configurations handles long jobs best. Kwame has only impressions from reading transcripts and needs numbers.

The Python example in the Claude Cookbook on context engineering (March 20, 2026) compares strategies on the Claude API by filling a `SessionResult` for each session. `token_trajectory` lists (turn, total context tokens). `events` describes compaction and tool-result clearing events. `tool_counts` maps tool names to call counts, and `file_reads` lists (turn, path) for each `read_file` call. `hit_limit` is True if the session stopped because it hit the context window.

The total includes cached tokens:

```python
u = response.usage
total_in = (
    u.input_tokens
    + (getattr(u, "cache_read_input_tokens", None) or 0)
    + (getattr(u, "cache_creation_input_tokens", None) or 0)
)
```

`usage.input_tokens` alone excludes cached tokens, so a plot based on it shows dips that are cache hits rather than context management. The loop sets `hit_limit` when it catches `anthropic.BadRequestError`.